**Q: So after Claude hands over the math check, it's supposed to suggest particular revisions rather than leave things open-ended. Is that right?**

Yes. Step 7 (Close) of Anthropic's `k12-check-for-understanding` skill tells Claude to ask whether the check is what the teacher needs and to offer at most two specific changes drawn from what that check is. The skill's examples are a different rigor level, a second item on the same learning component (the one idea within the standard that the check targets), or a constructed-response version. It rejects the generic "let me know if you want changes." If the teacher takes up one of the offers, Claude makes the change, rewrites both files (the student check and the teacher guide), and asks again.